**`embeddings.py` in `mongodb_on_cma`**

`embeddings.py` is an embedding and rerank client. It belongs to the `mongodb_on_cma` package in Anthropic's claude-cookbooks repository, which supplies setup boilerplate for the cookbook "Fraud Review Agent with MongoDB Atlas and Claude Managed Agents". The client works as an adapter: it takes the MongoDB Atlas AI endpoint and presents it through the `voyageai` interface. The stated reason for this design is that it makes the cookbook provider-agnostic.